**Q: Once a request comes out of cloudflared, what decides which MCP server gets it? And what stops it from being forwarded to some arbitrary address?**

Both jobs belong to the proxy, Anthropic's routing component in the stack for MCP tunnels on Claude Platform (research preview). It runs in your network and does three things. It terminates inner TLS, the encryption layer running from Anthropic's back end to the proxy. It checks that upstream IP addresses fall within an allowed range. And it looks at each request's hostname to route it to the right upstream Model Context Protocol (MCP) server, so a request for `docs.<your-tunnel-domain>` lands on the server exposed under that name.